A request like "Open example.com and tell me its heading" needs an agent that can navigate to a page and read it, and other web tasks also need it to interact with the page. For jobs that live on webpages, choose the browser use tool. Python and TypeScript developers reach it through the beta browser toolset class in Anthropic's SDKs, passing in a driver, the component that operates their browser.